# Worked example: updating a OneNote page from Claude Desktop

A project lead wants Claude to keep meeting notes current in OneNote through the local Microsoft 365 connector.

**Finding the page.** Claude lists notebooks and their sections with `onenote_list_notebooks`, lists a section's pages with `onenote_list_pages`, and fetches one page with `read_resource`, the same tool that retrieves a message, event, or file. The two listing tools need `Notes.Read` or `Notes.Read.All`.

**Choosing the write scope.** If the notes are in the lead's own notebook, `Notes.ReadWrite` allows creating, updating, and deleting pages. For a notebook that belongs to a team, a SharePoint site, or another user, the scope is `Notes.ReadWrite.All`. All four OneNote scopes need admin consent before they are listed in the connector entry's `scope` field, and they require Claude Desktop 19.9903.0 or later. OneNote is unavailable where `azureCloud` is `us-gov-high` or `us-gov-dod`.

**Predicting the prompts.** Whether `onenote_update_page` asks first depends on the mode:

| Where it runs | Version | Behavior |
| - | - | - |
| Task in Auto mode | 19.39161.1 or later | Can run with no prompt |
| Code session in Auto mode | 20.12914.0 or later | Can run with no prompt |
| Code session in bypass permissions mode | 20.12914.0 or later | Runs without asking |

The second row is easy to reach, because new Code sessions start in Auto mode even when nobody set `autoModeEnabled`. Eleven tools are excepted from this behavior: `outlook_delete_event`, `outlook_respond_to_event`, `outlook_set_vacation`, and the eight send tools. In Auto mode those keep asking unless `toolPolicy` allows them. To keep the prompt for the OneNote tool, the administrator sets it to `"ask"` in the entry's `toolPolicy` before devices update.